An issue's assignee, priority, labels, sprint, epic, story points, due date and components are gathered in one narrow column in Canopy, a JIRA-like project management app, together with the reporter, which is usually read-only. Time tracking is there too, with an estimate such as "2h", time spent such as "3h 30m", and a log work button, followed by any custom fields and created/updated timestamps. That 200px column is the right-hand sidebar of the issue detail panel, specified in `prompts/canopy/BUILD_PLAN.md` in Anthropic's archived anthropics/riv2025-long-horizon-coding-agent-demo repository.